When a response carries an error code that the SDK version doesn't know, the caller receives the error belonging to the response's HTTP status. Known codes select their own error wherever the spec declares error codes. A contributor who wants a new error for a status or a code changes the spec, since these errors are generated from it and are not written by hand. The `anthropic-sdk-rust` contributor guide, `CLAUDE.md`, tells contributors to leave this whole mapping to the generated code.